**Which folder in my bucket tells me the new storage setting works?** *Terse answer is fine. Enterprise Frontier Safeguards, Claude Platform.*

Watch `slab/` or `safeguards-data/slab/` in the bucket that you selected under **Sealed Safety Data storage**. Sealed Safety Data is the workspace's prompts, responses, and model reasoning, encrypted in Anthropic's format. Send the workspace test requests that contain no sensitive data, and new objects appear under one of those paths once your bucket selection takes effect. Hold real traffic for 10 minutes after the first one arrives. The check has a limit: when another workspace already sends data to that bucket, new objects don't show that your change took effect, so ask your Anthropic account team first. Enterprise Frontier Safeguards (EFS) is in beta.